The Code w/ Claude 2026 session "Where code meets court: AI at the legal-technical frontier" opens its description with two familiar uses of AI: it saves lawyers countless hours on research, and it helps developers reason through complex technical systems. The description then argues that patent law is unique because it demands both at the same time. Patent work, in its account, means researching across millions of documents while also comprehending the technical intricacies of novel inventions.